A colleague at a publishing house has just asked Claude to look up a manuscript through the company's internal tool. The engineer beside her needs to see whether a particular server handled that call, and has been scrolling through unfiltered logs.

For a Claude Enterprise MCP tunnel, filter the `mcp-proxy` log for `request completed` within 2 minutes of the tool call. On Helm:

```bash
kubectl -n mcp-tunnel logs -l app.kubernetes.io/component=gateway \
  -c mcp-proxy --prefix --tail=-1 --since=2m | grep "request completed"
```

On Docker Compose, from the install's deployment directory:

```bash
docker compose logs --since 2m mcp-proxy | grep "request completed"
```

Both commands read only the last two minutes, so run them promptly. An install with another name uses that name in place of `mcp-tunnel`. Find the line with the connector's hostname in `request_host`; status `200` or `202` at the time of the request means the tunnel works.